A documentation maintainer wants a formatting check to run only when his Claude Code agent changes files. His first attempt is one callback that fires for everything and begins with a chain of `if` statements on the tool's name.

In the Python Agent SDK, the `HookMatcher` dataclass does that filtering. It matches hooks, the callbacks the SDK runs at set events, to specific events or tools. Its `matcher` field is a tool name or pattern such as `"Bash"` or `"Write|Edit"`, with a default of `None`. Its `hooks` field is the list of `HookCallback` functions to execute, with an empty list as the default.

```python
async def check_format(input, tool_use_id, context): ...
async def log_shell(input, tool_use_id, context): ...

edits = HookMatcher(matcher="Write|Edit", hooks=[check_format])
shell = HookMatcher(matcher="Bash", hooks=[log_shell])
```